**Q: Why is `apr_disclosed` typed `boolean | null` in the Claude Cookbook ad moderation example? Surely null just means false.**

The two values mean different things, and the null is deliberate. In the guide "Content policy enforcement with Claude", `false` is a definite answer, while `null` means that the extractor couldn't tell, which is a legitimate result. The rule engine uses three-valued logic, so a missing value evaluates to unknown and is not handled as false. When a rule would fire but can't be confirmed, the outcome is `needs_review` in place of a confident verdict. Other fields in the ad-creative schema are nullable as well, including `depicted_person_apparent_minor` (`boolean | null`) and `age_gate_shown` (`integer | null`).